**Q: I allowed our MCP server's host in the self-hosted Claude Managed Agents settings file. Does anything else need allowing for workload authorization grants?**

Yes. For this beta feature, `mcp.allowed_hostnames` needs the host and port of three things: the MCP server, the authorization server, and the authorization server's token endpoint.

```yaml
mcp:
  allowed_hostnames:
    - mcp.example.com:443
    - login.example.com:443
```

In this example the issuer URL and the token endpoint both live on `login.example.com`, so one entry covers the two. A token endpoint on a different host or port needs its own host and port allowed. Keep your existing entries in the list when you add these.